# Binder Gauntlet: Route A compared with Route B

The guide to `binder-gauntlet`, Anthropic's Claude Code skill for designing de novo miniprotein binders, describes two ways to run the design loop. Route A uses one GPU machine, and Route B submits work to a cluster.

| | Route A | Route B |
|---|---|---|
| Purpose | First run | Scaling out |
| Where Claude Code runs | A GPU machine the user controls: a workstation, a cloud instance in the user's own tenant, or an interactive session on a cluster node | Wherever `kubectl` (Kubernetes) or `sbatch` (Slurm) runs |
| Where the tools run | On the same machine as the session | In batch jobs, one for each GPU step |
| What Claude Code does | Chooses the site, runs the tools, reads the results, applies the checks, writes the report | Writes and submits one job per tool per batch, reads logs and result tables, decides what to run next |
| Status, according to the guide | The method was developed and tested on it | Documented in `cluster/README.md`, not yet run on a customer's own cluster |

For Route A, the guide says that Claude Code and the open-source tools are all that is needed, and that compute, files and designs remain inside the user's own infrastructure. It suggests a modest start of one session, one GPU and a fixed time budget.

Moving to Route B changes how GPU steps are executed, while the design brief and the checks stay the same.

The order of the two routes depends on `TOOLS.md`. This file tells Claude how to call each tool on the user's machine, and it is the only one the user writes. The guide advises switching to Route B after Route A has proven that file.